Suppose an endpoint is unchanged, but code in the Anthropic SDK for Python now handles its response differently and the test assertions need updating. In that case it makes sense to update only the inline snapshots with `--inline-snapshot=fix` and leave the HTTP snapshots alone. HTTP snapshots are the captures that some anthropic-sdk-python tests take of the requests they make. When those do need refreshing, the contributor adds `--http-record`:

```bash
./scripts/test --inline-snapshot=fix --http-record -n0
```